**Q: Once a customer turns up on the EFS eligibility list, is there paperwork they need to fill out with Anthropic? What about the ones who don't turn up?**

A customer who has a direct agreement with your platform and appears on Anthropic's eligibility list for Enterprise Frontier Safeguards (EFS) has nothing to complete with Anthropic. They're eligible, and you can go ahead and mark their user profile as eligible for EFS.

A customer with a direct agreement who is missing from the list takes a different path. Raise the case with your Anthropic account team. For as long as Anthropic hasn't approved them, handle them as a customer without EFS.